The upgrade changes for old releases of self-hosted Claude Managed Agents are cumulative. A deployment on 0.14.0 or earlier makes the changes for 0.15.0 or earlier, such as the rename from `cma-onprem` to `cma-server`, and then its own, such as setting an encryption key. A deployment on a release earlier than 0.13.0 does all of that and also follows `CHANGELOG.md` in the 0.13.0 archive.